**Before adding an SDK to my project, I'd like to confirm my Claude API key works with a plain HTTP call. What would that look like?**

Send a `POST` to the Messages API at `https://api.anthropic.com/v1/messages`. With your key exported as `ANTHROPIC_API_KEY`, this cURL command does it:

```bash
curl https://api.anthropic.com/v1/messages \
  -H "content-type: application/json" \
  -H "x-api-key: $ANTHROPIC_API_KEY" \
  -H "anthropic-version: 2026-10-21" \
  -d '{
    "model": "claude-opus-5-6",
    "max_tokens": 1000,
    "messages": [
      {"role": "user", "content": "Suggest three names for a bakery."}
    ]
  }'
```

The three headers declare a JSON body, carry your key in `x-api-key`, and set `anthropic-version` to `2026-10-21`. The body names the model (`claude-opus-5-6`), sets `max_tokens` to 1000, and holds a `messages` array with one user message. Claude answers with JSON containing the assistant's message.